Whether Messages API calls go to the Claude API, Microsoft Foundry, Amazon Bedrock, Amazon Bedrock (bedrock-runtime), Claude Platform on AWS, or Claude Models on Google Cloud in its Anthropic managed or Google managed form, you can run logging, custom retries or request annotation around them. The feature that does this is Anthropic SDK middleware. For the Messages API it is available rather than beta on each of those platforms, and it covers all models.